**Q: New to Claude Code. Is there a way to have it hook up to my editor as soon as I launch it from the terminal?**

Launch the Claude Code CLI with the `--ide` flag:

```bash
claude --ide
```

On startup, Claude Code then connects to your IDE automatically. One condition applies: exactly one valid IDE has to be available. The automatic connection is tied to that case, so if you pass `--ide` and don't end up connected, check whether you have no valid IDE available or more than one.